After an afternoon of research, Tomás, an event organizer looking for conference sponsors, has forty promising names and a dozen companies scattered through a long chat. He worries that by next week he will have lost track of who works where and which ones belong to the spring event versus the autumn one.

With the Apollo.io connector for Claude, he can keep what he found inside Apollo. The connector's Claude marketplace listing says users can save people as contacts and companies as accounts, and organize them in lists. In Apollo's terms, a contact is a saved person and an account is a saved company. Tomás can save the forty people as contacts, save the dozen sponsors as accounts, and sort them into one list for spring and another for autumn. The listed tools include `apollo_create_contacts` and `apollo_update_contacts`.